Having checked each column of a sales table separately, a regional sales director now wants to know how the columns connect to each other and to the company's other tables. After profiling individual columns, the `/explore-data` skill in the data plugin of Anthropic's knowledge-work-plugins repository looks for five kinds of relationship or pattern. Foreign key candidates are ID columns that might link to other tables. Hierarchies are columns forming natural drill-down paths, such as country > state > city. Correlations are numeric columns that move together. Derived columns appear to be computed from others. Redundant columns hold identical or near-identical information. In her table, a customer ID could be a foreign key candidate, and a total that equals price times quantity would count as derived.